**My progress notes are cluttering the conversation**

Rafael, a backend developer, scattered progress messages through his Claude Code mod to trace which hooks run. They work, but each one shows up as a dim line in the conversation, and his teammates find the noise distracting. He has been commenting the calls out before every share.

He is calling `$.ui.log` with a single argument, and without a second argument `$.ui.log` adds a dim line to the transcript. Passing a second argument sends the line to the Claude Code debug log:

```js
$.ui.log('message', { to: 'debug' })
```

Rafael adds `{ to: 'debug' }` to his tracing calls and keeps the one-argument form for messages meant for the transcript. To read his lines, he starts Claude Code from the shell with `--debug`, or with `--debug-file <path>` to choose where the log goes.